To limit where shell commands write in Claude Code, Anthropic's changelog says to use sandboxing. The advice addresses a gap in the setting that keeps Write, Edit, and NotebookEdit inside the working directories. That setting acts on those three file tools, and shell commands are among the things it leaves uncovered, along with MCP tools and hooks. Its name is:

```
permissions.blockWritesOutsideWorkingDirectories
```